A solo developer has a recipe app on Google Play and suspects that its store page is underused: fields may be half empty, and rival apps may rank for search terms his text never mentions. He wants a diagnosis that changes nothing while it looks.

The `aso-audit` skill in the AppFollow AI Toolkit plugin, listed in the Claude marketplace, fits this need. It runs an ASO (app store optimization) audit of one app on the App Store or Google Play, and it works per market. The audit is read-only and consists of eight scored checks. Among them are listing fill, the top terms in the text, terms that are close to page one, and keyword gaps against search rivals. Listing fill addresses his worry about empty fields, and the keyword gap check addresses his worry about the rivals' terms.